An endpoint engineer at a manufacturer is tightening a Claude Cowork deployment on Claude Enterprise before staff begin delegating tasks to Claude. He wants limits on outbound network traffic, desktop add-ons and mounts. He has clicked through the admin console looking for one page that holds all three.

The three security controls are configured in three different places:

- **Network egress allowlists** are in the admin console, under the organization's Capabilities settings.
- **Desktop extension allowlists** are in the admin console, under the organization's Connectors settings.
- **Mount controls** are set through the organization's MDM tool, its device management system.

He can finish the two allowlists in the console, while mount controls need him or the MDM admin to work in the MDM tool. This hardening step comes after role-based access controls are in place and before deployment.